A developer has drafted an optional WebSocket add-on for the Model Context Protocol (MCP) and has been calling it `websocket-transport` in his notes. A reviewer tells him that the bare name is incomplete.

What he needs is an extension identifier, the unique name of an MCP extension. SEP-2133, created on 2025-01-21, set its format:

```
{vendor-prefix}/{extension-name}
```

Two examples of the format:

```
io.modelcontextprotocol/oauth-client-credentials
com.example/websocket-transport
```

The names follow the same rules as MCP `_meta` keys, with one exception: for an extension identifier the prefix is mandatory. That is why `websocket-transport` alone fails review. If his company owned `example.com`, he would name the extension `com.example/websocket-transport`. SEP-2133 is a Final, historical record, so he should confirm the rule against the current MCP specification before publishing.